**Q: I logged in with `org:admin`, so I figured I could put any scope on a Claude API federation rule, including `org:admin` itself. Right?**

Not necessarily. The `oauth_scope` field of a federation rule holds the space-separated OAuth scopes granted on the access token that the rule mints. It is separate from the `org:admin` scope on the token that you use to call `POST /v1/organizations/federation_rules`.

With an OAuth token, you can set and manage rules whose scope is `workspace:developer` or `workspace:inference`:

```json
"oauth_scope": "workspace:developer"
```

Setting other scopes, such as `org:admin`, may need a Console session, and so may managing rules that carry them. The field is required when you create a rule and cannot be an empty string.